The owner of an online language school is tired of sending students out of her lesson portal whenever a class starts. She wants the whole video call, with its familiar controls, to appear inside her own site and mobile app.

The Zoom plugin covers this case. It is a Claude plugin for planning, building and debugging Zoom integrations, kept in the partner-built folder of Anthropic's knowledge-work-plugins GitHub repository. Its "Embed Meetings" use-case guide describes using the Zoom Meeting SDK to embed complete Zoom meetings, with Zoom's UI and features, into a web or mobile application. That matches her goal, since she wants the full meeting experience inside her product. The guide lists `zoom-meeting-sdk` as the primary skill needed, and its file is at `partner-built/zoom-plugin/skills/general/use-cases/embed-meetings.md`.